For an overnight job that tags 50,000 stock photo captions, a developer submits the requests to Claude as a batch, each with a JSON output schema. Her live tagging endpoint already has a retry loop for compile-related errors, and she is about to copy it into the batch job.

A JSON output schema makes Claude's response follow a JSON Schema, and the Claude API compiles it before Claude runs. Two errors can arise at that stage: a 429 `rate_limit_error` with the code `schema_compilation_rate_limit_exceeded`, when the organization's share of compile time is used up, and a 529 `overloaded_error`, when the API is busy compiling schemas.

Outside a batch, the caller retries later. Inside a batch, the API does the retrying itself and continues until the batch expires. The copied loop isn't needed while the batch is open, though the automatic retries end at expiry.